**Q: Finance is asking whether Claude could start billing us the higher "fast" price without our doing anything. What is that option, exactly?**

It won't switch on by itself. Fast mode on Claude Platform is opt-in: in the Messages API, a request gets it when you set `speed: "fast"`, and that request is then charged at premium pricing.

What the premium buys is generation speed. The same Claude model runs under a faster inference configuration and produces up to 2.5x the output tokens per second that it would at standard speed. Intelligence and capabilities stay as they are, so you aren't paying for a smarter model or accepting a weaker one. Only certain models support fast mode, Claude Opus 5.5 among them, and availability depends on the platform you use.